**Why one offering admits customers that the other can't**

A customer who isn't eligible for Enterprise Frontier Safeguards (EFS) could still be served with EFS on Claude Platform through a fraud check, but not through a coding assistant. The reason lies in what each allows. The fraud check takes a purchase and shows "approved" or "declined," so instructions and output are both limited. The coding assistant accepts any request and returns the code that Claude writes, so neither is. That makes the fraud check non-promptable and the coding assistant promptable.